**Q: Our cert has ages left on it, but it doesn't list a new hostname we want on the tunnel. Is there a separate "amend certificate" procedure? (Claude Enterprise MCP tunnel, certificates from our own CA.)**

Adding a hostname is done through renewal, the same procedure that you follow before the expiry date. Issue a fresh `tls.crt` and `tls.key` from your certificate authority (CA), check them, write both files to each install, and confirm the reload in the `mcp-proxy` log. To pass the check, the new certificate has to show each route's hostname, or the wildcard for your tunnel domain, as a `DNS:` entry.

You don't need to restart anything for the change, because the proxy picks up the new certificate on its own.